A developer has just registered his podcast-summary app for macOS in the Claude Console. Back in Xcode, he wonders which value links the Swift code to that registration, since there is no API key to paste.

The value is the client ID. His registration is an app integration for App Attest, which lets genuine iOS and macOS installations call the Claude API with short-lived tokens. Every app integration has a client ID of the form `clid_...`. He finds it in the Claude Console on the integration's **Overview** tab and copies it.

In the app, he passes it to `.appAttest(clientID:)` from the Claude for Foundation Models Swift package:

```swift
.appAttest(clientID: "clid_...")
```

The string `clid_...` stands for his full client ID. The package is in beta and requires the OS 27 betas.